A sticky note on a monitor reads "inventory-sync agent is paused, leave it alone." The note was written after last night's backup, and now the engineer at this auto parts shop needs to put that backup back into self-hosted Claude Managed Agents. Will the agent stay stopped?

Not by default. A database restore lifts agent pauses that were made after the backup, and that includes pauses from risk detection.

The procedure for this case is called "Keep a pause through a database restore." Follow it unless you're sure of two things: no agent was paused since the backup, and no sandbox was force-stopped since the backup. Any doubt on either point means you follow it. The engineer here knows of one pause already, so the work begins with that procedure, which then leads back to the regular restore steps.